**What should drive edits to prompts, keywords and assessment criteria?**

After launch, three parts of a Claude content moderation system remain open to refinement: its prompts, its keywords and its assessment criteria. Measured data should guide those edits. A team assesses the system's performance on a regular basis, using metrics such as precision and recall, then adjusts those parts iteratively and measures again. Anthropic includes this loop in its production best practices for moderation with Claude, under the name "Continuously evaluate and improve."